**GitHub organization policy blocks in Claude Code**

"A GitHub organization policy is blocking Claude" describes a group of Claude Code errors raised by commands that start a cloud session, such as `/autofix-pr`. Before creating the session, Claude Code checks Claude's access to the repository on GitHub. If GitHub refuses because of an organization policy, Claude Code goes no further and displays a message that names it. The three policies with their own messages are an IP allow list, single sign-on, and a Microsoft Entra ID Conditional Access policy. Run the command again once the block has been resolved.